A procurement lead at a large consumer brand is filling in a vendor summary for a video tool that the marketing department wants, and one row asks how the vendor treats enterprise customers' data. For Runway, the company whose Runway Agent and Runway Ads products use Claude as their reasoning layer, Anthropic's case study names three privacy standards that enterprise customers get: no training on their data, zero data retention and GDPR compliance. The reason given is that brands make some of their most sensitive assets in Runway, so they expect these standards. The three items are stated for enterprise customers specifically, and the procurement lead writes that condition into the row next to them.